# Design note: what Claude is told when a desktop action fails

**Scope.** This note covers a team that runs the computer toolset (`BetaAbstractComputerToolset20260801`, beta in the Claude Python and TypeScript SDKs) in a loop it wrote itself, without the SDK's tool runner. The team already has a browser agent, and the browser toolset's guidance on handling errors and on running without the runner carries over, with the differences recorded here.

**Decision 1: write every error message ourselves.** Claude reads a computer tool's error text, and also any text a tool returns, up to a cut at 4,096 characters. The SDK leaves local paths visible in both. An uncaught exception that mentions a file on our machine would therefore put that path in the conversation. Each tool method catches its exceptions and raises `ToolError` (a `throw` in TypeScript) with wording we chose.

**Decision 2: copy the runner's text for skipped calls.** One turn can hold several computer calls. When one fails, the tool runner answers the later ones in that turn with:

```
Not executed: an earlier computer action in this turn failed.
```

Our loop sends that sentence unchanged. The constant from the browser agent can't be reused, because skipped browser calls get different text.

**Decision 3: don't count on browser checks.** The computer class accepts `configs`, `confirm`, and `tool_configs` (`toolConfigs` in TypeScript), passed as they are for the browser class. Three browser features have no counterpart: the URL policy that vets `navigate` calls, the file policy that vets upload paths, and the state report that describes the current page. Approval logic for the desktop goes in `confirm`, the callable that approves or refuses a call.